If you want Claude Code to run the ripgrep (`rg`) already installed on your machine rather than the `rg` included with Claude Code, turn off the built-in copy. The environment variable for this is `USE_BUILTIN_RIPGREP`, and the value is `0`. Adding it under the `env` key of `~/.claude/settings.json` applies it every time `claude` runs:

```json
{
  "env": {
    "USE_BUILTIN_RIPGREP": "0"
  }
}
```